Checking whether an ad "has a responsible-drinking message" can be done with a regex, which is brittle, or by letting a model judge the meaning. In the Claude Cookbook guide "Content policy enforcement with Claude", the ruleset compiled by Claude with Opus often takes the second route and creates a model-judged value called a derived field. The result is arguably an improvement, at the price of more surface resting on model judgment. The policy owner gets to weigh that choice since the rules exist as a reviewable artifact. Clause coverage typically still matches the hand-written comparison ruleset, `rules.golden.json`.